**Our team is polyglot and we're moving everything on GCP to Workload Identity Federation for Claude. Do we have to write the token exchange in each language?**

You don't. Each Anthropic SDK runs the exchange of the identity token for a Claude API access token, and the refresh loop, when you supply its identity token option:

| SDK | Option |
|---|---|
| Python | `identity_token_provider` |
| TypeScript | `identityTokenProvider` |
| PHP | `identityProvider` |
| C# | `IdentityTokenProvider` |
| Go | `option.WithFederationTokenProvider()` |
| Java | `IdentityTokenConfig` |
| Rust | `.identity_token()` |

Where the option accepts a token provider, meaning something the SDK calls to obtain an identity token, give it one that returns a fresh token from the Google Cloud metadata server.